**How do I switch on auto mode for a custom tool in Claude Managed Agents, and what happens if I set nothing?**

Set `permission_policy` to `{"type": "auto"}` in the tool's definition:

```json
"permission_policy": {"type": "auto"}
```

With that field in place, the server checks each call to the tool, allowing calls it judges safe, denying those it judges high-risk, and asking you when it can't tell. If you leave the policy unset, the tool gets the default for custom tools, which is `always_allow`, so auto is something you have to turn on. The feature is in beta as of its December 9, 2026 announcement. Your app still runs the tool, so it needs to check `evaluated_permission` on each `agent.custom_tool_use` event first.